Code that builds every request body from one template can break on the second turn of a Claude API message thread (beta). If the template writes `"tools": null` or `"system": null` where a value isn't needed, the continue request fails with a 400 error, just as it would with real values. The thread already holds the system prompt and tool definitions from the create request, which is the only place to send them and their `cache_control` breakpoints. For that reason, `system` and `tools` are called create-only fields.